**Push delivery (`events/stream`) in MCP Events**

Push is the delivery mode of the Model Context Protocol (MCP) Events extension in which a long-lived `events/stream` request delivers events as notifications. According to SEP-3415 (created 2026-10-05, Final), it gives low latency to stdio servers, to local agents and to HTTP clients that can hold a stream open. The requirement falls on the server, which has to keep one connection per subscription. Scale-to-zero deployments and deployments with a cap on connections cannot meet that requirement.